A property-maintenance app's developer lost a machine's stored keys last month, rebuilt them, and now trusts a quick command's output as the full picture of what remains in service.

The proxy of a Claude Enterprise MCP tunnel can use an old certificate authority (CA) that the fingerprint command doesn't print. Before any revocation, add the old fingerprint from your records to the in-use list in either case:

* A CA replacement failed or isn't finished, or a CA was lost, and a proxy, including one on an added host, might still serve the old server certificate.
* An install that has ever connected to this tunnel prints nothing, or prints a fingerprint that an Owner doesn't find under **Certificates**.

If a case applies and you have no record, revoke nothing and contact your Anthropic account team. Research preview tunnels need release 3.0.0 or later.